`serverName` in Claude Code's MCP allowlist, `allowedMcpServers`, may contain only letters, numbers, hyphens, and underscores. A display name such as `claude.ai Slack` doesn't fit that rule. To allowlist a claude.ai connector that Claude Code fetches itself, use a `serverUrl` entry, which matches a remote server's URL exactly or with `*` wildcards. Connectors that a cloud host delivers to self-hosted sessions are a separate case, with entries documented under "Connector traffic leaves your network".